The `data` property on the result of `$client->beta->sessions->resources->list($session->id)` holds the resources attached to a Claude Managed Agents session, such as files. PHP code iterates over it and reads `$entry->id` and `$entry->type`. One type is an exception: an entry whose `type` is `memory_store` has no `id`, so the loop should `continue` past it. The method is part of the Claude PHP SDK's beta namespace.

```php
$listed = $client->beta->sessions->resources->list($session->id);
foreach ($listed->data as $entry) {
    if ($entry->type === 'memory_store') continue; // has no id
    echo "{$entry->id} {$entry->type}\n";
}
```